A small marketing agency has one working connection to the Claude API, set up by Tomás. A new colleague messages him asking for "the login string" so that she can test an idea. The same afternoon, Tomás is writing to Anthropic support about an error and considers pasting the string in to speed things up.

He should do neither. A Claude API key is confidential in the same way that a personal password is, and it is never to be shared. The colleague who needs access to the Claude API should obtain a key of her own. The support request should describe the problem without the key, because a key does not belong in public discussions, emails or support tickets. That rule covers even messages that pass only between Tomás and Anthropic.